# Lookup table: from a developer's request to the Managed Agents feature

The Managed Agents API on Claude Platform is the API that supports outcomes, with Beta status and support for all models. An outcome gives a session a description of the finished result and a rubric, and the agent iterates while a grader scores the work. Requests that come up around such a session often belong to a neighboring feature.

| What the developer says | Feature to use |
| --- | --- |
| "Each of my users has their own credentials." | Vaults |
| "I want responses as they are produced." | Session event stream |
| "I need to stop or redirect a run in progress." | Session event stream |
| "The agent has to process this dataset." | Adding files |
| "The agent should keep revising until my criteria are met." | Outcomes |

**Vaults** handle authentication. The developer registers per-user credentials, and the registration happens when sessions are created.

**The session event stream** is the channel for a running session. It covers sending events, streaming responses, and interrupting or redirecting the session. During an outcome, a `user.message` event steers the work and a `user.interrupt` event pauses it. Steering is optional, since the agent pursues the outcome by itself.

**Adding files** supplies input. Files are uploaded and then mounted in the sandbox, the environment in which the agent works, and there they can be read and processed. Deliverables travel the other way: the agent writes them to `/mnt/session/outputs/`, and the developer lists and downloads them through the Files API.